A school administrator formats the parent newsletter the same way every month and wants an AI agent to have the method on hand without being told again.

The answer is an Agent Skill, a folder that packages instructions for an agent. Anthropic describes how to create one: write a SKILL.md file with a name, a description of what the skill does and when to use it, and step-by-step instructions. Then add any scripts or reference files and install the folder where the agent can find it.

The name and description go in YAML frontmatter, as in Anthropic's example:

```yaml
---
name: brand-style-guidelines
description: Anthropic's official brand colors and typography…
---
```

The description matters because the agent matches requests against it. In Claude Code, the folder goes in `~/.claude/skills/` (personal) or `.claude/skills/` (project). In claude.ai, it is uploaded as a zip.